Ingrid builds dashboards for a platform team that collects telemetry from Claude Code. She wants to tie the record of a decision about a tool call to the record of its outcome, and to chart how big the inputs are. Her teammate wants his custom bottom bar to show the session's effort and thinking state.

Claude Code 2.1.119 added fields for both of them. In OpenTelemetry output, the `tool_result` and `tool_decision` events include `tool_use_id`, which gives Ingrid a field present on both event types. The `tool_result` event also includes `tool_input_size_bytes`, the input size she wants to chart.

For the status line, the JSON passed on stdin includes `effort.level` and `thinking.enabled`. Her teammate's script can read those two values from its input and display them. All of these fields require 2.1.119 or later.